Operators of a verifier for the beta Access Transparency transparency log get 30 days or more of warning before a planned new key puts its first signature on a checkpoint (a signed statement covering all log entries). If the change is a planned rotation, the Compliance API's `log_keys` array shows the key throughout that time too. Keys that have been retired are not dropped and keep their service dates. The announcement itself appears in Anthropic's published key fingerprints table.